Sofia's logistics agent uses one large model for everything, from planning a reroute to copying order fields and adding up fees. Much of that work needs little judgment. Task decomposition is the model routing pattern that fits agents built on the Claude API: split the task and assign each piece to the cheapest model that can handle it.

Planning and judgment tend to warrant a bigger model. Once the plan exists, execution is often mechanical enough for Haiku, and sometimes deterministic enough to need no model at all. Sofia sorts her steps accordingly: the reroute decision stays on a bigger model, field gathering is a candidate for Haiku, and the fee sum becomes ordinary code. The Claude Cookbook cost optimization guide (August 9, 2026) applies the pattern to insurance claims, with five Haiku subagents collecting facts and one Sonnet call recommending the action.